**`Agent type '<plugin>:<agent-name>' not found` in a plugin eval**

The error `Agent type '<plugin>:<agent-name>' not found. Available agents: ...` is expected in the baseline runs of Claude Code's `claude plugin eval`, the runs made without the plugin for comparison. It occurs when Claude dispatches one of the plugin's agents there and the Agent tool call fails. The list in the message contains only agents that exist without the plugin, such as the built-in subagents. Runs with the plugin loaded do offer the agent under its namespaced name: the `code-reviewer` agent of a plugin named `my-plugin` is `my-plugin:code-reviewer`.